Lab meetings and thesis committee meetings draw on overlapping planning documents. For the lab, the suggested materials are the Skill 8 elevator pitch, Skill 5 decision tree updates, the most recent setback and response from Skill 6, and the Skill 4 parameter strategy, on which colleagues give input. For the committee, they are the Skill 8 3-slide deck, a walk through the Skill 5 decision tree, Skill 2 risk mitigation and Skill 4 parameter flexibility. Both lists come from Skill 9, the Meta-Framework of the scientific-problem-selection skill in Anthropic's bio-research plugin (knowledge-work-plugins repository).